**What comes back after archiving a service account**

*After I archive a service account via the Claude API, is the response empty, or can I log something useful?*

A successful call (HTTP 200) to the beta Archive Service Account endpoint returns a `BetaServiceAccount` object, the organization's named non-human identity. An example body:

```json
{
  "id": "svac_01SDCCSbTxrXDpWc1phhtcfK",
  "archived_at": "2019-12-27T18:11:19.117Z",
  "archived_by_actor_id": "archived_by_actor_id",
  "created_at": "2024-10-30T23:58:27.427722Z",
  "created_by_actor_id": "created_by_actor_id",
  "description": "description",
  "name": "ci-deploy-bot",
  "organization_role": "admin",
  "type": "service_account",
  "updated_at": "2024-10-30T23:58:27.427722Z",
  "updated_by_actor_id": "updated_by_actor_id"
}
```

You get the `id`, `name`, `description`, `organization_role` and `type`, three timestamps (`created_at`, `updated_at`, `archived_at`), and three actor IDs (`created_by_actor_id`, `updated_by_actor_id`, `archived_by_actor_id`). If the account was already archived, `archived_at` keeps its original value.